**Q: Does Claude scan a document to decide whether it's sensitive? Our auto-labeling policy should have caught a file, yet Claude read it.**

Sensitivity label blocking in Claude (beta, Enterprise plans) works from labels alone. It compares your organization's list of blocked Microsoft Purview labels with the label that Microsoft reports, or with the label stored in the document or email attachment. Content that is unlabeled or mislabeled may not be blocked, and the same goes for content whose label Microsoft hasn't recorded yet.

That last case may explain your file. Microsoft records newly applied labels on its own schedule, including labels from auto-labeling policies and library defaults. Until Microsoft records the label, Claude can read the content.